No authority cited in an incoming cease-and-desist letter is to be relied on until someone has checked it independently. To support that check, every citation in the triage memo is marked inline for review of its applicability, currency and jurisdiction, using `[SME VERIFY: applicability / currency / jurisdiction]`, and is labelled with its origin: Westlaw, user provided, model knowledge — verify, or web search — verify. The ip-legal plugin's `/ip-legal:cease-desist` skill, in Anthropic's claude-for-legal repository, sets this rule under the memo heading "Legal basis cited".